**Reading a refused delete in Claude Code agent view**

You delete a background session in Claude Code, but it remains, and agent view shows a refusal with text like `exited 1` followed by the beginning of some stderr output. The message also tells you whether a second delete of the session would remove the directory regardless. This happens when the worktree directory still exists after a non-zero exit from your `WorktreeRemove` hook, the hook that cleans up worktrees created by `WorktreeCreate`.